Before mapping a new batch of cells onto his institute's trained model, a research software engineer wonders what has to happen to the data object so that the model will accept it. The genes are already matched.

Step 3 of the query-mapping workflow in `scarches_mapping.md`, part of the scvi-tools skill in Anthropic's bio-research plugin, covers this. scArches (single-cell architecture surgery) maps a new dataset, the query, onto a pre-trained reference model. Preparing the query object `adata_query` takes two calls:

```python
adata_query.layers["counts"] = adata_query.X.copy()

scvi.model.SCVI.prepare_query_anndata(adata_query, reference_model)
```

The first line stores the raw counts in a layer named `"counts"` by copying `adata_query.X`. The second, `prepare_query_anndata`, aligns the query data structure to match the reference. Here `reference_model` is the model loaded earlier with `scvi.model.SCVI.load`. After these two lines, he can create the query model.